A platform engineer at a retailer wants the company chat bot to have a command that files "I need a bigger Claude allowance" on an employee's behalf. She goes looking for an endpoint that creates such a ticket and finds none.

In Claude Enterprise, this object is called a spend limit increase request, and it comes into being when a member clicks **Request more usage** in claude.ai. The Spend Limits API, available to Claude Enterprise organizations only, does not create these requests. It lists them, retrieves them, and approves or denies them.

She redesigns the bot accordingly. The employee command tells people to click **Request more usage** in claude.ai. For admins, the bot reads submitted requests from `GET /v1/organizations/spend_limit_increase_requests`, using an Enterprise Admin API key with the `read:spend_limits` scope.